Sending `tools` again, minus one entry, is the only update that some stored Claude Managed Agents agents will accept. The same agents can't start a new session that would run with that entry: the request is refused with a 400. The entry in question is a custom tool, meaning a tool executed by your application, whose name begins with the disallowed prefix `ant__`. An update that omits `tools`, or that still lists the tool, isn't accepted.